Some financial analyses come around again and again, such as a portfolio performance review prepared for quarterly reporting. An analyst who has found a series of prompts that gets good results from Claude can keep that series for the next round. Claude Academy's tutorial "Financial analysis workflows with Claude" gives this as a next step: save successful prompt sequences as templates for recurring analyses.